"Remember you can use computer_batch to combine sequential actions in a single tool call when they don't depend on intermediate screenshots." Anthropic suggests appending that system-level line after the next tool result when a model keeps issuing one action per call although a batch would fit, and `computer_batch` or `browser_batch` is exposed beside the standard tools. The timing of each batch stays with the model; the line only steers it back toward batching. Anthropic's May 13, 2026 guide for the Claude 4.6 family and Opus 4.7 names this experimental technique the batch reminder.